A finance team on Claude Platform on AWS might see new cloud provider charges for key operations, bucket reads and writes, and storage, with no corresponding fee from Anthropic. Network transfer may appear too, and its size can depend on Anthropic accessing the bucket from Anthropic's own regions. That billing pattern belongs to Enterprise Frontier Safeguards (EFS), a beta feature that Anthropic doesn't charge for.